**Invoices that are nearly all simple, with a few tricky ones**

Imagine a Claude API pipeline processing invoices where most follow a standard layout and a small share raise real judgment calls. A cheaper model can drive the routine majority, with extra help brought in only for the outliers. The feature that supports this split is the advisor tool. Before adopting it, ask whether an inexpensive indicator can flag the difficult invoices. Lacking one, recognition of difficulty falls on the cheaper driver model, which is the main risk of the arrangement.